**`usage.input_tokens` when prompt caching is on**

`usage.input_tokens` in a Messages API response counts only the uncached billed input when prompt caching is on. In a long agentic search run, most of the actual context consists of cache reads, which are tracked separately in `usage.cache_read_input_tokens`. The Claude Cookbook's three-question agentic search demo, run with `claude-sonnet-5-5`, totaled just 624 input tokens against 21,863 output tokens. The Python below prints all three counters from `result`, the dictionary returned by the harness's `sample()` loop.

```python
print(
    f"tokens: in={result['usage']['input_tokens']:,} out={result['usage']['output_tokens']:,} "
    f"cache_read={result['usage']['cache_read_input_tokens']:,}"
)
```